**What comes first when attaching an encryption key to a workspace?**

*I've created my key and I'm about to write the Terraform for my Anthropic workspace. Is there a prerequisite? And I assume I follow the instructions for whichever cloud holds the key?*

There is a prerequisite: grant Anthropic access to the key before you attach it to the workspace.

Your assumption needs correcting, though. The location of the key doesn't decide the procedure. With the Anthropic Terraform provider, the attachment method depends on the platform that your provider block uses: the Claude API, Claude Platform on AWS, or Claude Models on Google Cloud (Anthropic managed). Look at your provider block, and follow the steps for that platform. Attaching is permanent, since an attached key can't be detached or replaced.